**Algorithms and token type a connector's authorization server allows**

A JWT arriving with `alg` set to `none`, to HS256 or another HMAC algorithm, or to anything besides ES256 or RS256 must be refused by a Claude connector's authorization server. So must one whose signature doesn't verify with a key in the issuer's key set, or whose `typ` header isn't `oauth-id-jag+jwt`. A library may not look at `typ`, in which case checking it falls to the developer. These rules are the Signature and Type checks for identity assertions in Enterprise Managed Auth, a feature of Claude Team and Enterprise plans.